`xhigh` and `max` are the `effort` levels at which Claude Opus 5 and Claude Haiku 5.5 reject `thinking: {type: "disabled"}` with a 400. At `high` or below, both models accept it, as in the request fragment below. Removing the `thinking` parameter does not sidestep the limit on Claude Opus 5, since thinking is on by default for that model and the Claude API then runs the request with adaptive thinking.

```json
{
  "thinking": {"type": "disabled"},
  "output_config": {"effort": "high"}
}
```